The call to join comes back with success, yet the handler that should announce the join never runs. Dmitri, a contractor adding video to a Windows kiosk program with the Zoom Video SDK, has stared at this for an hour. The Windows Video SDK troubleshooting guide in the Zoom plugin for Claude (in anthropics/knowledge-work-plugins) describes this very symptom: `joinSession()` returns success but `onSessionJoin()` never fires. It calls a missing Windows message loop the #1 cause of callbacks not firing, and says that when callbacks such as `onSessionJoin` and `onUserJoin` stay silent, the loop is almost certainly what is missing. A message loop is the code that takes messages off a thread's queue and dispatches them, and the SDK delivers its callbacks that way. Dmitri should search his code for `PeekMessage` or `GetMessage` on the thread that calls `joinSession()`.